**`client.beta.messages.create` with `compaction` (Python)**

In the Python SDK, `client.beta.messages.create` requests a server-side compaction summary when it is given the `compaction` setting and the beta header. Server-side compaction is a beta Claude API feature that replaces older messages with a summary.

```python
summary = client.beta.messages.create(
    model="claude-opus-5-5",
    max_tokens=16000,
    betas=["compact-2026-09-04"],
    system=system,  # the same system prompt
    tools=tools,  # the same tools
    messages=history,  # the whole conversation
    compaction={"type": "summarize"},
)
```

Here `system` and `tools` match the agent's other requests, and `history` holds the whole conversation. Check `stop_reason` before using the result, because a summary doesn't always come back.